# Handing a downloaded file to another tool: notes for executor authors

Suppose Claude uses the browser use tool (`browser_toolset_20260801`) to fetch a price list and then needs to process it with the bash tool. The link between the two steps is the download report that your application places in `browser_state.state_changes`, on the result of the call during which each event occurred. You assign a `download_id` so that `download_started` can be matched with the eventual `download_completed` or `download_failed`, which may come several results later because downloads are asynchronous.

**Should the completion include `path`?** Include it only if a tool sharing the environment, such as bash or `file_upload`, can open the file at that location. If none can, leave it out, and `download_id` remains the sole identifier. The entry goes on the result of whichever call is running when the transfer ends:

```json
{
  "type": "download_completed",
  "download_id": "dl-1",
  "url": "https://example.com/pricing/price-list.csv",
  "path": "/home/user/downloads/price-list.csv",
  "size_bytes": 48213
}
```

**How does Claude learn the location?** The API writes one text line per entry, below the result's own text and above any Tab Context footer (the rendered tab list). This one ends with `Saved to "/home/user/downloads/price-list.csv". Size: 48213 bytes.` Any member's result can carry such lines, `zoom` and tab-management results included, so your own text can skip the subject.

**What if the path contains backslashes or quotes?** Send it as is. Quoting `url`, `path` and `error`, and escaping double quotes and backslashes within them, happens in the API.

**Can the filename come from the URL?** Only after sanitizing, because the remote server supplies `url`. Redirected URLs often carry signed query-string credentials too, so strip unwanted parameters before reporting.